Synapse is a plugin listed in the Claude marketplace, at claude.com/marketplace/plugins/synapse. The listing describes it as the "Synapse.org MCP server by Sage Bionetworks for collaborative research data management." MCP stands for Model Context Protocol, and an MCP server is the component through which Claude connects to an outside service, which here is Synapse.org. Sage Bionetworks is the organization named as the server's maker. The plugin's page offers an "Add to Claude" link.